A regional theatre's stage manager asks Claude for rehearsal documents in Word. Sometimes she wants a fresh call sheet, and sometimes she wants one time changed on yesterday's sheet. The developer wrote a single list of steps for both jobs, so the instructions never say which steps belong to which request.

Those instructions live in an Agent Skill, whose `SKILL.md` file Claude reads when the Skill becomes relevant. The conditional workflow pattern guides Claude through a decision point like this one. Its first step determines the kind of task, and a routing line for each kind names the workflow to follow:

```markdown
## Document modification workflow

1. Determine the modification type:

   **Creating new content?** → Follow "Creation workflow" below
   **Editing existing content?** → Follow "Editing workflow" below
```

The creation workflow and the editing workflow come next, as steps 2 and 3. A new call sheet goes down the first branch, and the changed time goes down the second.